Downloading a voicemail from Zoom Phone calls for a file ID, not the voicemail ID. The ID is placed after a `download` segment in the path, and the method is GET:

```
GET https://api.zoom.us/v2/phone/voice_mails/download/{fileId}
```

In the Zoom Phone API inventory that ships with the Zoom plugin for Claude (GitHub repository anthropics/knowledge-work-plugins), the summary for this request reads "Download a phone voicemail", and the operation behind it is identified as `phoneDownloadVoicemailFile`.